**How should an agent deliver its conclusion with the fewest tokens?**

An agent that triages bug reports through the Claude API might end each run with free prose surrounding the two or three values that the application uses. Describing a format in the prompt helps, and there is a stricter option for agents. Define a tool whose schema matches the desired result, and have the model call it when the work is done. This final-answer tool gives the tightest output shape available to an agent, which trims output tokens and the wait that comes with them. Test quality afterward, because a narrow schema may exclude something the task required.